The skills validator and the `claude --debug` command are tools for diagnosing problems with Claude Code skills, which are pieces of guidance that Claude Code reads automatically when a request matches. They help with four kinds of issue: triggering, loading, priority conflicts, and runtime problems. The debug command is:

```
claude --debug
```